`extraKnownMarketplaces` is a Claude Code setting that registers plugin marketplaces. Its value is a map in which each key is a marketplace name and each value is an object with `source`, the marketplace source that says where Claude Code fetches `marketplace.json` from. This example registers `your-marketplace` from a git repository at its `main` branch:

```json
{
  "extraKnownMarketplaces": {
    "your-marketplace": {
      "source": {
        "source": "git",
        "url": "https://git.example.com/your-org/your-marketplace.git",
        "ref": "main"
      }
    }
  }
}
```